# Reference note: what removing a Claude Tag authorization server changes

An authorization server connected to Claude Tag appears in the **Authorization servers** table on the **Federated agent access** page. To disconnect it, click **Remove** in its row and confirm with **Remove server**.

**What ends**
- Within about a minute, Claude stops using the connection, in threads already running as well as new ones.
- The connection is taken out of its access bundle.
- Agent Proxy, which holds the access tokens for Claude's requests, discards its token along with the connection.

**What remains**
- An access token that your server already issued is still valid with your server until it expires.
- The audience address (the **Issuer URL**, or the token endpoint if that field was empty) stays registered as a gateway and keeps its place in the limit of 5 registered gateways. Click **Remove** in that address's row of the **Gateways** table to free it. Changing the server's address takes both removals, followed by a new connection with the new address.

**What to save if you plan to reconnect**
Copy the token endpoint, bundle, allowed hosts and any audience from the server's row. Take the **Methods** and **Path prefixes** limits from **Edit connection**, and the places where the connection applies from the connector's **Access from** table. The console doesn't display **Resource**, **Scope** or **Allowed API paths**, so those must come from your own records.

**What you may not get back**
The connect dialog's **Access bundle** list leaves some bundles out, including the **Organization** bundle and those Claude Tag makes for one channel, workspace or connector. A server that lived in one of these must go into a different bundle, which gives its tokens a different `profile_id` and can alter where the connection applies.